**Q: Need the "no limit" values for the `ant` worker's idle timeout and tool concurrency. Same number for both?**

No, each flag has its own off value. On the `ant` CLI worker for self-hosted Claude Managed Agents (beta):

| Flag | Controls | Default | Off |
| --- | --- | --- | --- |
| `--max-idle` | Wait time while a session is idle | `60s` | `0` |
| `--max-concurrent-calls` | Tool calls of a session running at once | `1` | `-1` |

To disable both:

```bash
ant beta:worker poll --max-idle 0 --max-concurrent-calls -1
```

That line works only when the poller runs sessions in process. If `ant beta:worker poll` has an `--on-work` script, it ignores the two flags, and you pass them to the `ant beta:worker run` command that your script starts.